A front-end developer reading through Anthropic's algorithmic-art skill in the anthropics/skills repository wants to know where the web page for each artwork comes from, and whether Claude is meant to write its layout fresh every time. It is not. The file `templates/viewer.html` is the required starting point for all HTML artifacts that the skill produces. The skill calls it the foundation because it contains the exact structure and the Anthropic branding that each artifact needs, and it tells Claude to start from the template file, not from scratch. To learn which parts stay and which get swapped out, the developer can open the file itself: its extensive comments mark exactly what to keep versus what to replace.